**Troubleshooting: spend rose after moving to a cheaper Claude model**

*Symptom.* An agent built on the Claude API was switched to a model with a lower per-token price, expecting the savings seen in a published measurement. The bill went up or barely moved.

*Likely cause 1: failures are being paid for several times.* A failed attempt is billed like any other. You pay for its tokens, pay again for the retry, and absorb whatever the bad result costs further down the pipeline.

*Likely cause 2: the job takes more turns.* The previous model may have had a higher sticker price yet completed tasks in fewer turns, which can make it the less expensive of the two in practice.

*Likely cause 3: the expected saving came from someone else's workload.* Anthropic's published cost measurements give the direction and rough size of an effect and are not guarantees. Per-model figures change with each model release, so fetch the Pricing and Cost Optimization pages for current values. A number becomes true for your project only after you validate it there.

*Fix.* Recompute the comparison as cost per completed task instead of cost per token, reading quality alongside spend. If the project has an eval, treat the model switch as one step of a hillclimb: test that change alone against the eval, keep it if it holds up, and revert it otherwise.